**What do `Next`, `Current` and `Err` each do on the paging iterator?**

*New to this pattern. I called a `ListAutoPaging` method in the Anthropic Go SDK and got an iterator, not a slice.*

That iterator walks through every item across all pages of a paginated list, requesting further pages as it needs them. `iter.Next()` advances and serves as the loop condition, `iter.Current()` gives you the item you're on, and `iter.Err()` reports any error once the loop is over. With message batches, it looks like this:

```go
iter := client.Messages.Batches.ListAutoPaging(ctx, anthropic.MessageBatchListParams{
	Limit: anthropic.Int(20),
})
for iter.Next() {
	batch := iter.Current()
	fmt.Println(batch.ID)
}
if err := iter.Err(); err != nil {
	panic(err.Error())
}
```

Keep the `iter.Err()` check after the loop in your own code.